The 1-hour TTL (time-to-live) in Claude prompt caching keeps an entry alive for longer, at a write price of 2× the base input price. That premium pays off in one window only: requests sharing the prefix start 5-60 minutes apart. Typical cases are a user replying after 20 minutes, or an agentic side-task or generation that runs past 5 minutes between reads.

```json
"cache_control": {"type": "ephemeral", "ttl": "1h"}
```